The 1M-token context window for Claude Opus 4.6 and Claude Sonnet 4.6 could be reached through four platforms on the day Anthropic announced its general availability. It was offered natively on the Claude Platform, and it was also available through Amazon Bedrock, Google Cloud's Vertex AI, and Microsoft Foundry.